Programmatic tool calling on the Claude API pauses code execution whenever Claude's script calls one of your tools. The response then stops with `stop_reason: "tool_use"` and carries a `container` ID along with a `tool_use` block for the requested tool. Inside that block, the `caller` field identifies the code execution run that made the call. Your application returns the tool result, which lets the script continue and complete.